Renewing a server certificate locally takes no Tunnels API call, which is why one workload in a Helm-installed Claude Platform MCP tunnel (research preview, programmatic access) can stay outside your federation rule. Kubernetes RBAC, granted by the chart itself, is all it needs. That workload is the CronJob that runs daily for certificate renewal, under a ServiceAccount separate from the setup component's. Both account names derive from the Helm `fullname`, but the rule is written for the setup component's account alone.